**Commenting on an Asana task through the API**

To leave a comment on an Asana task, a caller creates a story, which is Asana's record for both comments and system activity. The request is `POST /tasks/{task_gid}/stories` with plain `text` or rich `html_text` under `data`, and success returns `201`. System stories cannot be made this way, since comments are the only kind that can be created. Reading the feed back takes `GET /tasks/{task_gid}/stories`, which pages by offset and marks each story's `type` as `comment` or `system`. According to the asana-api skill in Anthropic's claude-tag-plugins repository, your own comment is changed with `PUT /stories/{story_gid}` and deleted with `DELETE /stories/{story_gid}`.